**Third-party marketplace plugins and listing edits**

Plugins from third-party marketplaces changed how they pick up edits in Claude Code 2.1.340, released on December 8, 2026. From that version, most edits to a plugin's marketplace listing reached users only with a new version of the plugin or a reinstall. The rule covered most listing edits rather than all of them.